SEP-2148, titled "MCP Contributor Ladder", is a Process-type SEP of the Model Context Protocol (MCP) project. It was created on 2026-01-15 by authors David Soria Parra and Sarah Novotny, with David Soria Parra as sponsor, and was submitted as pull request #2148. Its status is Final, which means the text is kept as a historical record of the design as accepted. Protocol changes made after finalization do not appear in it, and the current MCP specification and its changelog hold the authoritative requirements.